In Anthropic's financial services guide to building autonomous AI agents, Claude is described as "Anthropic's family of state-of-the-art foundational models designed for safety and reliability." The wording treats Claude as a family of models. Claude is the model family that the guide uses to build its agents, which are deployed through Amazon Bedrock.